A spreadsheet at a solar installation company is meant to hold one row for each set of tools that Claude can use in Slack. The developer who fills it automatically wants to know whether an empty result for the field-scheduling channel means that Claude has no access there.

It doesn't prove that. The rows come from List Bundles in the Claude Tag API, which is in beta and available only to Claude Enterprise organizations. A Bundle is a named set of access, such as connectors and repositories. The API skips the Bundles that Claude Tag itself manages, and one example is a Bundle that Claude Tag creates for a channel. The scheduling channel could have one of those.

The developer keeps calling List Bundles and listing each Bundle's targets with a key that has the `read:claude_tag` scope, then looks in claude.ai for access missing from the lists.